**Q: In VS Code, Claude proposes an edit as a diff. I thought I had to click inside the diff before saving would accept it. Still true?**

No. Claude Code 2.1.337 (December 4, 2026) changed how proposed diffs work in the VS Code extension. Saving a proposed diff accepted the edit with no click in the diff first. Keep that in mind if you save out of habit, because the save counts as acceptance of Claude's edit.

The same change affected the diff's buttons: the Accept and Reject icons began to show at once beside a Claude tab. You can accept by saving or with the Accept icon, and decline with the Reject icon.